**The `aggregates` fields in a `claude plugin eval` result**

The suite-wide `aggregates` fields in the JSON result of Claude Code's `claude plugin eval` summarize the whole run. `aggregates.overallScore` is the mean case score across the suite. `aggregates.casesPassed` counts the cases at or above `--threshold`, and `aggregates.casesTotal` gives the total. `aggregates.meanDelta` is the mean `Δ` (with-plugin score minus no-plugin score) across cases, under the two-arm mode that runs cases both with and without the plugin.

```bash
jq '.aggregates.overallScore' aggregate-result.json
```